A large-scale rewrite from Python to Rust was carried out with Claude under the direction of two engineers, Arvin Aminpour and Bharat Mediratta. The code they migrated belongs to the service through which every request to the Claude Messages API passes. Anthropic's Claude Resources page lists their discussion of the project as "Migrating the Messages API from Python to Rust."